**`type: vault` in an `ant apply` file**

`type: vault` marks a file as a Claude API vault for `ant apply` (vault files need `ant` CLI 1.34.0 or later). It's one of two ways to do so; the other is keeping the file in `vaults/`.

```yaml
type: vault
display_name: Staging
```

A name such as `vault_staging.yaml` is not enough. `ant apply` can infer other kinds from a file name that starts with the kind, but it makes an exception for vaults because other tools call their secrets files `vault.yml`.